A logistics company's IT team is building an inventory dashboard for its Claude Enterprise organization. The developer already holds a Compliance Access Key, the `sk-ant-api01-...` key used for the Compliance API, and has searched the `/v1/compliance` endpoints in vain for a list of the add-on packages that staff can install.

Those packages are plugins, and both plugins and plugin marketplaces belong to the Plugins API, which is part of the Admin API. They are not a Compliance API resource. The existing key can still do the job: while the Compliance API is on, a Compliance Access Key that carries the `read:compliance_org_data` scope can call the Plugins API's read endpoints directly. The developer should confirm that the Compliance API is on, check the key for that scope, and point the dashboard at the Plugins API read endpoints.